**Q: I reran my preserved-thinking test with `--stream` and the explanations vanished. Can I report the fix as done?**

Not on that evidence. `drop_block_probe.py`, which replays conversations against the Claude Messages API, prints its "why:" line from the `anthropic-thinking-prefix-mismatch` response header. That header is unpublished and can be missed on streamed responses, so `--stream` mode may print no "why:" line even when a conversation broke. A missing header or line means "no diagnosis", not "no break". To verify the fix, diff consecutive requests with `prefix_diff.py` and check `input_transformations`, returned under the beta header `thinking-binding-controls-2026-08-01`, where `[]` means no `thinking` block was dropped and none failed the check.